The `matter-briefing` skill in the litigation-legal plugin of Anthropic's claude-for-legal repository loads four files as context, where `[slug]` identifies the matter:

```
~/.claude/plugins/config/claude-for-legal/litigation-legal/matters/_log.yaml
~/.claude/plugins/config/claude-for-legal/litigation-legal/matters/[slug]/matter.md
~/.claude/plugins/config/claude-for-legal/litigation-legal/matters/[slug]/history.md
~/.claude/plugins/config/claude-for-legal/litigation-legal/CLAUDE.md
```

`_log.yaml` holds the matter's structured row, `matter.md` is the narrative intake, and `history.md` is the event log. `CLAUDE.md` provides the risk calibration and the relevant stakeholders, which gives "risk: high" a specific meaning instead of a generic one.